**Recipe: one long answer from several requests, in Python**

*Goal.* Get a very long response from claude-opus-5-6 without writing token-handling code.

*Ingredients.* The Anthropic Python SDK and Resumable Messages, a beta feature that lets an assistant turn pause and continue in a later request through a resumption token.

```python
from anthropic import Anthropic, BetaAutoResumeMiddleware

client = Anthropic(middleware=[BetaAutoResumeMiddleware(max_resumes=3)])

with client.beta.messages.stream(
    model="claude-opus-5-6",
    max_tokens=32768,
    messages=[{"role": "user", "content": "Write a 20,000-word history of lighthouses."}],
) as stream:
    response = stream.get_final_message()

print(response.stop_details)
```

*Steps.*

1. Attach the middleware when you create the client. Its `max_resumes` argument sets the ceiling on resuming requests for each turn, which is three here.
2. Call the beta interface. For requests through `client.beta.messages`, the SDK switches Resumable Messages on and adds the beta header, so the call above names neither.
3. Read the final message. It holds the output of all the requests as one response. If you display the stream as it arrives, text from before a pause is not shown a second time.
4. Inspect the result before you use it. The example prints `response.stop_details`.

*Cautions.* The history of lighthouses may still be unfinished. That happens when the turn reaches the `max_resumes` limit or when a response gets no token, so the last response always needs a check. The single `response` object also hides the number of calls behind it, and the API bills every request that the SDK sent, including each resuming one.